**Reviewing a PR that calls `compact_20260112` a third context editing strategy. Correct?**

*The author lists it next to the two `clear_*` types in our Claude API wrapper.*

No, ask for a change. `compact_20260112` belongs to compaction, a separate feature that summarizes and has its own beta, `compact-2026-01-12`. Context editing prunes, removing content without replacing it, and runs under the beta `context-management-2025-06-27`. It has two strategies:

- `clear_tool_uses_20250919` clears old tool results.
- `clear_thinking_20251015` clears thinking blocks.

The wrapper should therefore treat these as two features, each paired with its own beta string. If the author's goal is a summarized history, that is compaction. If the goal is dropping stale tool output while keeping the conversation structure, that is context editing.